Agentic coding, as Anthropic describes it in the article "What are the key benefits of transitioning to agentic coding for software development?", is a way of working in which an AI system such as Claude Code executes an entire development task autonomously. The agent navigates the codebase, understands its dependencies, modifies multiple files and verifies that its changes work correctly. Anthropic sets this apart from AI-assisted coding, where traditional tools complete syntax and answer questions about documentation.